No new reasoning text on screen doesn't mean that a Claude API stream is broken. To diagnose the quiet, check three cases. Did answer text show up first? Then Claude skipped thinking. Did a big chunk appear and then nothing for a while? Thinking can arrive in bursts. Is the model Claude Opus 5.6 or Claude Sonnet 5.6? Those two hold the summary until reasoning is over. All three are ordinary behavior of streaming thinking summaries, which a request turns on by setting `display` to `"summarized"` inside `thinking`.